**`CLAUDE_CODE_GATEWAY_HINT_HEADERS`**

`CLAUDE_CODE_GATEWAY_HINT_HEADERS` controls whether Claude Code sends its gateway hint headers, which include `x-claude-code-request-class` and `x-claude-code-compaction`. With the variable unset, Claude Code sends them on a direct connection to the Anthropic API. A value of `1` sends them on a custom proxy or a third-party provider such as Amazon Bedrock or Claude Platform on AWS. A value of `0` stops them on every connection, direct connections to the Anthropic API included. The variable requires Claude Code v2.1.273 or later.

```bash
export CLAUDE_CODE_GATEWAY_HINT_HEADERS=1
claude
```